**Orchestrator for Claude Code self-hosted runners in production**

An orchestrator, such as Kubernetes or Compose, is what should run a Claude Code self-hosted runner in production. The runner is the process that executes cloud sessions in a self-hosted environment, a public beta on Team and Enterprise plans. The orchestrator has two jobs here: restart the runner whenever it exits, and wait longer between restarts when the runner keeps exiting right after it starts. Restarting by hand is the approach for a first test on a single host.